While provisioning a concierge agent for a new hostel, a Go script got a server error from `client.Beta.Agents.New()`. The developer dumped the response, spotted `x-should-retry: true`, and began writing a loop that simply repeats the call whenever that header appears.

The Anthropic Go SDK declined to retry on purpose. For most methods it obeys `x-should-retry`, but for some create methods, including this one, it retries only on 429 Too Many Requests or when it couldn't connect. Every other error is handed back unchanged, header or not.

A blind loop risks duplicates. The API might already have created the agent when a server error occurs, or when the connection drops or times out after the request was sent. The script should first check whether the agent exists and call the create method again only if it doesn't.